The launch checklist for a marathon race finder has an open item: "Turn on the thing where Claude trims search results with code." The developer has looked for a flag, a header or an extra tool to switch on, and has found none.

Nothing needs switching on. The feature is dynamic filtering, in which Claude writes and runs code to filter web search results before they enter the context window. On Claude 4.6 and later models (Fable and Mythos included), it is built into Claude API web search and web fetch versions dated `_20260209` or later, and it activates automatically. No beta header is passed, and the `code_execution` tool does not have to be declared separately for it. This is enough:

```json
{
  "tools": [
    { "type": "web_search_20260318", "name": "web_search" },
    { "type": "web_fetch_20260318", "name": "web_fetch" }
  ]
}
```